Error codes 4700-4741 are the common Zoom OAuth error codes, according to the partner-built Zoom plugin for Claude, which helps plan, build and debug Zoom integrations. A developer who needs details on one specific code is directed to `oauth-errors.md`, the complete error reference in the `references` folder of the plugin's OAuth skill. Both the numeric range and that pointer come from the skill's redirect URI troubleshooting page, `redirect-uri-issues.md`, which is part of Anthropic's knowledge-work-plugins repository on GitHub.